# Troubleshooting rejected requests to List User Activity

These entries cover `GET /v1/organizations/analytics/users` in the Claude API, which reports per-user activity for organizations on a Claude Enterprise plan to API keys with the `read:analytics` scope.

**The date is rejected as too recent.** Data typically lags by 1 day, and the lag varies by query. Read the error, which names the latest available day, and request that day or an earlier one. Figures that change on a later read are expected: they may be revised by a few percent over the following days.

**`ending_date` is not accepted.** This exclusive end of a range, a UTC date in YYYY-MM-DD format, is valid only alongside `starting_date`. It may not fall later than today or more than 366 days after `starting_date`. When omitted, it becomes today, fixed when the first page is served and reused for the whole pagination sequence.

**A filter returns 400.** `filter[]` entries have the form `dimension:value`, and only `project_id`, `rbac_group_id` and `user_id` are supported dimensions. The parameter holds at most 100 entries, combined as OR within a dimension and AND across dimensions.

**A grouped request returns 400 once sorting is added.** With `group_by[]` present, sending `order_by` fails, and so does sending `order` without `order_by`. Remove both.

**A sort field does not work.** Check three restrictions:

- `order_by=last_activity_date` requires `starting_date`.
- Values under `chat_cowork_unified_metrics` work only where Chat and Cowork unified is available.
- Under a `project_id` filter, the supported metrics shrink to `chat_metrics.message_count`, `chat_cowork_unified_metrics.chat.message_count` and `last_activity_date`.